Knitters watch a custom pattern scroll onto the screen as `claude-sonnet-5` writes it. Afterward the app needs the whole reply in one piece to fill a printable pattern card, and the developer isn't sure whether to ask the conversation object or the stream for it.

The app keeps each chat in a message thread, a beta feature (header `message-threads-2026-08-12`) that holds the conversation on the server between turns. With the SDK helper in Python, TypeScript, and Ruby, a turn is streamed with `thread.stream(...)`, and the finished response comes from the stream object:

```python
stream.get_final_message()   # Python
```

```typescript
stream.finalMessage()        // TypeScript
```

```ruby
stream.accumulated_message   # Ruby
```

The helper records the response when the stream reaches the `message_stop` event, so the app reads the stream to its end before building the card.